Recordings of a cooking school's live classes now land in an S3 bucket that Sunita, the operations lead, is responsible for. She asks what to set on the AWS side so the files are protected and can be recovered.

With Zoom Video SDK BYOS (Bring Your Own Storage), the recording files live in the customer's bucket and are managed by the customer and AWS, while Zoom holds the metadata. The BYOS guide in the partner-built Zoom plugin of Anthropic's knowledge-work-plugins repository lists three security best practices for the S3 side:

- Enable S3 encryption, using SSE-S3 or SSE-KMS.
- Enable bucket versioning for recovery.
- Audit IAM roles regularly for least privilege.

Sunita turns on one of the two encryption options, enables versioning on the bucket, and puts a recurring review of the IAM role that Zoom uses on her team's calendar.